**Three services, three different version strings**

A news publisher has three small services that let Claude search a remote archive server. Two call the Claude API, and one runs on Claude Models on Google Cloud (Anthropic managed). A developer tidying the code notices that each service sends a different dated beta header and suspects that two are wrong.

The services use the MCP connector, a beta feature that connects Messages API requests to remote Model Context Protocol servers. Beta headers give access to experimental features before they join the standard API, and the connector requires one. On the Claude API and Claude Models on Google Cloud (Anthropic managed), any of these three qualifies:

- `mcp-client-2026-11-21`
- `mcp-client-2026-09-15`
- `mcp-client-2025-11-20`

A service sending one of those values already meets the header requirement on both platforms. A service still sending `mcp-client-2025-04-04` is on the deprecated version and should migrate to `mcp-client-2025-11-20`.